**Upgrading a status page from polling to live tailing (Managed Agents, PHP)**

Version one of an internal status page showed what a Claude Managed Agents session (beta) had done so far. It needed no server-sent events connection, only the `list()` method on `$client->beta->sessions->events`:

```php
foreach ($client->beta->sessions->events->list($session->id)->pagingEachItem() as $event) {
    echo "{$event->type}: {$event->id}\n";
}
```

The same object has two more methods. `streamStream($session->id, ...)` follows live events, and `send($session->id, events: [...])` posts events such as custom tool results. Version two must join a session that is already running and keep updating, so it combines `streamStream()` with `list()`.

Order matters. The stream opens first and buffers whatever happens while the history is being paged. Some events can then show up in both places, and their IDs identify the duplicates.

```php
$streamingClient = new GuzzleHttp\Client(['stream' => true]);
$stream = $client->beta->sessions->events->streamStream(
    $session->id,
    requestOptions: ['transporter' => $streamingClient],
);

$seenEventIds = [];
foreach ($client->beta->sessions->events->list($session->id)->pagingEachItem() as $event) {
    $seenEventIds[$event->id] = true;
    echo "{$event->type}: {$event->id}\n";
}

foreach ($stream as $event) {
    if (isset($seenEventIds[$event->id])) {
        continue;
    }
    $seenEventIds[$event->id] = true;
    echo "{$event->type}: {$event->id}\n";
    if ($event->type === 'session.status_idle' && $event->stopReason->type !== 'requires_action') {
        break;
    }
}
$stream->close();
```

The old polling loop survives as the seeding step for `$seenEventIds`. The live loop ignores known IDs and stores each unfamiliar one before printing it. It stops at an idle event unless the stop reason is `requires_action`, which means a call is paused for an answer. This listing only displays events, so code that answers paused calls, including an unanswered `ask` in the history, still has to run.